`code-reviewer` is a sample agent in the `code-quality` plugin, the standard example in plugin-dev's plugin-structure skill (anthropics/claude-plugins-official). Its listed expertise is bug detection, security analysis, performance, standards compliance and test coverage. The review process has five steps: an initial scan, a line-by-line deep analysis of changed code, context evaluation, comparison against best practices, and prioritized recommendations. For each file reviewed, its output format calls for an overall assessment, critical issues (must fix before merge), important issues, suggestions and positive feedback.